**Q: A coworker told me Claude Code already has the same security review built in, so I don't need CI just to try it. Is she right?**

She is, according to the README of anthropics/claude-code-security-review. It states that Claude Code ships a `/security-review` slash command by default, and that the command provides the same security analysis capabilities as the Claude Code Security Reviewer GitHub Action workflow. The difference is where the analysis happens. The GitHub Action runs on pull requests and can post its findings as PR comments, while the slash command is integrated directly into your Claude Code development environment. Typing `/security-review` there starts a review of all pending changes.